To read an Anthropic organization's rate-limit entries from a Terraform configuration, use the Anthropic provider (source `anthropics/anthropic`, currently a public beta) and declare its `anthropic_rate_limits` data source. The entries come back in `items`, a list that cannot be set, only read. No argument is required. A configuration can narrow or cap the result with any of three optional ones, `group_type`, `model` and `max_items`.

```hcl
data "anthropic_rate_limits" "some" {
  group_type = "model_group"
  max_items  = 10
}
```